# Briefing: controlling what the Claude Code Base Action installs and runs

**Subject.** The Claude Code Base Action (`anthropics/claude-code-base-action@beta`) is a thin wrapper that installs and runs Claude Code in a GitHub Actions workflow. Several optional controls shape that runtime.

**Node.js version.** The version comes from an environment variable called `NODE_VERSION` rather than from an input. It belongs in the step's `env` block and defaults to '18.x'. Values such as '20.x' and '22.x' are also documented examples.

```yaml
- name: Run Claude Code with Node.js 20
  uses: anthropics/claude-code-base-action@beta
  env:
    NODE_VERSION: "20.x"
  with:
    prompt: "Your prompt here"
    anthropic_api_key: ${{ secrets.ANTHROPIC_API_KEY }}
```

**Dependency caching.** The `use_node_cache` input enables Node.js dependency caching for projects that have lock files. Its default is `'false'`.

**Custom executables.** Two inputs accept paths to executables of the caller's choosing. `path_to_claude_code_executable` points to a custom Claude Code executable, and when its value is a name with no slash, that name is looked up on `PATH` only. `path_to_bun_executable` points to a custom Bun executable. Both default to an empty string.

**Plugins.** Installation is driven by a pair of newline-separated lists. The `plugins` input names the Claude Code plugins to install, one per line. The `plugin_marketplaces` input lists the Git URLs of plugin marketplaces to install, also one per line. Each is empty by default.